To make sure the answers recorded in an MCP server evaluation file are right, the person or agent who wrote the questions is told to work them out firsthand. That means reading the XML file to learn its schema, loading every task instruction, and solving each task with the MCP server's own tools. The correct answers found this way are gathered together and substituted for any wrong ones in the document. Anthropic's mcp-builder skill sets out these steps as the verification process of its MCP Server Evaluation Guide.